**File transfers to a connector in Claude Code**

File transfers, a beta feature of Claude Code, send a file from your computer to a claude.ai connector (an MCP server added in claude.ai) that supports them. Ask Claude and name the file:

```text
Attach ./reports/q3-summary.pdf to the ticket I opened today
```

If a permission prompt appears, approve it. A file can be up to 499 MiB. Session, version, settings and plan requirements also apply, including Claude Code v2.1.333 or later.